Custom spinner tips for Claude Code can live in their own local JSON file, up to 256 KB, shaped as an array of entries or as an object holding a `tips` array. Changes to the file show up only at the next start, since each process reads it once. Give its absolute or `~/` path in `spinnerTipsOverride.tipsFile`, as in `"tipsFile": "~/team-tips.json"`, from user, `--settings` or managed settings on v2.1.247 or later. Organizations using server-managed settings can't set this path there. They either ship inline `tips` or put the path in a `managed-settings.json` on disk.